Before any text can be classified through the Claude API in Python, the code needs the SDK package, a client object and a model to call. The package is added with `%pip install anthropic`, and the remaining pieces take three lines:

```python
from anthropic import Anthropic
client = Anthropic()
MODEL_NAME = "claude-haiku-5-5"
```

With that constant, moderation requests go to `claude-haiku-5-5`. These are the opening steps of the example code in "Building a moderation filter with Claude", a Claude Cookbook recipe published March 3, 2024.